A program manager at a tax office now has a full map of her old system and faces the next question: which pieces can move early, and which need caution?

Anthropic's article on COBOL modernization covers this in a phase called risk analysis and opportunity mapping. Once the codebase is mapped, AI can assess which components are safe to move and which need careful handling. Four signals guide the assessment. Modules with high coupling, meaning many ties to other modules, can be riskier to modernize. Isolated components surface as candidates for early, independent modernization. Duplicated logic points to refactoring opportunities, where code is restructured without changing behavior. Areas with accumulated technical debt get documented before they become migration surprises.